**`claude_insights_report_attribution_viewed`**

`claude_insights_report_attribution_viewed` is a Compliance API activity type about Smart Reports, Claude's aggregate analyses of an organization's usage. It is recorded in three cases: a report is viewed or downloaded with its usage findings attributed to individual, identified members; a session that the report lists is inspected from that attributed rendering; or an organization admin is shown which members one of the report's recommendations suggests. The default rendering identifies no member.

```
GET /v1/compliance/activities?activity_types[]=claude_insights_report_attribution_viewed
```